A travel-planning assistant built on the Claude API passes users' itineraries to an outside flight-search service and a calendar tool. Its developer is writing an internal note on data flow and drafts the line "nothing is kept anywhere," because the company has a no-storage agreement with Anthropic.

The line overstates it. Legacy zero data retention (Legacy ZDR) means that Anthropic does not store prompts or responses at rest after the API response returns, except where needed to comply with law or combat misuse. It does not cover data processed by third-party websites, tools, or other integrations. Some of those services may have similar offerings, so the developer should review the data handling practices of the flight-search service and the calendar tool individually.

Flagged content and legal holds also fall outside Legacy ZDR, so the note should list both as exclusions.